**Which permissions the key needs**

A museum network's developer is writing a weekly report on how Claude is configured across the organization's Slack channels. Later, the same tool will also change that configuration. What should she ask for when requesting a key?

The Claude Tag API (beta, Claude Enterprise organizations only) manages Claude Tag in Slack and authenticates with an Enterprise Admin API key. A scope is a permission on that key, and exactly two of them grant access:

- `read:claude_tag` grants every `GET` endpoint.
- `write:claude_tag` grants every `POST` and `DELETE` endpoint.

For the report, `read:claude_tag` is enough. Once the tool both reads and changes things, its key needs both scopes, because the write scope doesn't grant reads. An existing key that carries only other scopes won't do, since no other scope grants access to this API.